A host has to be told that a resource from an MCP app is an interactive widget, to be rendered in an iframe instead of shown as raw markup. A URI such as `ui://widgets/contact-picker.html` follows a scheme that is only conventional. The mandatory signal is the MIME type `"text/html;profile=mcp-app"`, which the `build-mcp-app` skill in Anthropic's `mcp-server-dev` plugin sets through a named constant, `RESOURCE_MIME_TYPE`.

```typescript
mimeType: RESOURCE_MIME_TYPE,
```